The `estate-and-tax-brief` skill, part of Anthropic's Claude for Financial Advisors plugin, fixes the timing of its fallback when the household's CRM isn't connected. Claude may offer to connect the CRM, or ask the advisor to summarize the last meeting manually, but only after the brief file has been written. The skill's stated reasoning is that "a brief with one pending section is the deliverable, while a question with no brief behind it is a stall," and that in a single exchange the advisor may never see a file at all.